**Operator briefing: running the Sentry autofix quickstart unattended**

The Sentry autofix quickstart from anthropics/claude-quickstarts turns new Sentry errors into pull requests using Claude Managed Agents sessions that a webhook starts. This briefing covers what those sessions can spend, reach and hold, and when an operator has to sign in.

**Spend.** Two settings bound cost. `AUTOFIX_MAX_USD` gives every session a hard spend cap, $10 at list prices by default, and a session pauses on reaching it. `AUTOFIX_MAX_ACTIVE`, 3 by default, sets how many fixes may run at once. When a burst of new issues arrives, the overflow is logged and skipped instead of multiplying the cap.

**Reach.** Outbound traffic from the environment is denied apart from three destinations: GitHub, package registries and the Sentry MCP server. The web tools are switched off. The agent gets only Sentry's read tools plus Seer, Sentry's root cause analysis, which leaves it unable to resolve or reassign an issue itself.

**Secrets.** Neither the GitHub token nor the Sentry tokens are readable from the sandbox. A git proxy adds the first and the MCP proxy adds the others, so code in the session can act with both.

**Token upkeep.** An Anthropic vault credential stores the Sentry MCP server's access token and refresh token, and Anthropic handles the refresh. It checks the access token before a session connects, and when that token has expired it exchanges the refresh token at the token endpoint recorded in the credential. An operator signs in again only after that refresh fails.